Filing, sending or executing something requires explicit confirmation, privilege markers are placed conservatively to avoid an accidental waiver, and each citation carries a tag showing where it came from, so a reviewer knows which ones need checking. These guardrails support a division of labor in which software reads documents, applies the playbook, spots issues and drafts the memo, while the review, verification and decision stay with a lawyer. That is how the README of Anthropic's claude-for-legal Product Counsel Plugin describes its outputs, each of them a draft for attorney review and "not a legal conclusion."